**Q: Release is Friday. Can I skip the staging run for Claude Sonnet 5.6 if every code change passed review?**

Keep it. Testing in a development environment before you switch production traffic is the final item on the Claude Sonnet 5.6 migration checklist for Messages API code, and it applies whichever Sonnet or Haiku model you start from.

Two tuning steps come earlier on the list. First, test several effort levels, set one, and measure your cost. An effort level might not produce the same amount of thinking as it did on another model, so compare quality and cost on your own tasks. Second, review your prompts, because instructions written for another model can work differently on Claude Sonnet 5.6. Once those are done, run the migrated code in development and then move production over.